**I take notes in Granola all week and can never find anything afterwards. Say I remember a client said something memorable but not when. How can I dig it up through Claude?**

The Granola plugin for Claude lets you search your meetings four ways: by topic, by person, by company or by date. If you remember the client but not the day, searching by person or company is the natural starting point. You can also browse your Granola folders through Claude. For the client's actual words, the plugin can pull exact quotes from transcripts. That step depends on your plan, since transcript access needs a Granola Business or Enterprise plan.